Uploading a Zoom user's profile picture is a POST to `/users/{userId}/picture` (`userPicture`), and a DELETE on that path removes it (`userPictureDelete`). To see a user's permissions, an integration calls GET `/users/{userId}/permissions` (`userPermission`). For settings, `/users/{userId}/settings` takes GET to read (`userSettings`) and PATCH to update (`userSettingsUpdate`). The names in parentheses are operation IDs from the Zoom Users API, as recorded in the reference file of the Zoom plugin in anthropics/knowledge-work-plugins.